**"No label found" and "labels aren't read for this file type" (Inference hooks)**

Two uploads can both show up without a Microsoft Purview label and still be different cases for an AI security server in Inference hooks (Claude Enterprise; file checks in beta). For the first, Anthropic found no label. The second is a kind of file, such as a text file or an image, from which Anthropic never reads labels. In the upload request, called a file frame, the first has `sensitivity_labels.type` `found` with an empty `labels` list, which can otherwise hold up to 16 unordered labels. The second looks like this:

```json
{"type": "not_applicable"}
```